Handpicked teams, a defined scope, clear timelines and often a protected budget set an AI pilot apart from an AI program in production. Team members are often chosen for enthusiasm and capability, and the funding is often shielded from an organization's normal dynamics. Because a pilot is built to succeed in these ways, it does not represent production conditions. Anthropic makes this argument in its September 2026 article "Deploying AI from pilot to production."